Priya leads a small team that builds an AI agent whose output is a matter of taste, and whose behavior depends on everything that happened earlier in a session. She wants to hear how another company tests an agent like that, and she asks a colleague whether any recorded talk covers it.

One does: "Evals for subjective, stateful agents," presented by Yikai Zhu and Ajay Arasanipalai, who both work at Descript. Evals are the tests a team runs to measure how well an agent performs. The talk was part of Code w/ Claude 2026, Anthropic's developer conference, and took place in San Francisco on May 7, 2026, from 11:30AM to 12:00PM. Anthropic recorded the San Francisco conference for replay, so Priya can look for the session by its title or by the two speakers' names.